A consultant runs the same Rust admin tool for several client companies, and she has been writing each company's name into a config comment to remember which setup is which. She would prefer that the tool fetch the organization's details from Anthropic's API at startup.

The Anthropic Rust SDK (`anthropic-sdk-rust`) provides this on the organization accessor. `client.organization().retrieve(OrganizationRetrieveParams)` calls `GET /v1/organizations/me`, and awaiting it returns `OrganizationInfo`.

```rust
// params is an OrganizationRetrieveParams
client.organization().retrieve(params).await
```

The path ends in the fixed word `me` and has no ID placeholder, yet the method still takes a params struct like the SDK's other methods. The accessor is spelled in the singular, `organization()`, although the URL uses the plural `organizations`.